**Authentication for Remove Federation Rule Workspace**

The Claude API's Remove Federation Rule Workspace endpoint (beta), which disables a workload identity federation rule for a workspace, requires an OAuth access token carrying the `org:admin` scope. There are two ways to get such a token. One is to log in with this command:

```bash
ant auth login --scope org:admin
```

The other is to obtain the token through a workload identity federation rule. An Admin API key does not work for this endpoint.